**Our gateway does the AWS signing. Can Claude Code skip it on Claude Platform on AWS?**

*We already have a gateway that signs outbound AWS calls. I'd like Claude Code to leave signing to it. The gateway also wants its own token.*

Set `CLAUDE_CODE_SKIP_ANTHROPIC_AWS_AUTH=1`. Claude Code then sends its requests unsigned, and your gateway attaches the SigV4 headers (AWS's request signature) before it forwards them to AWS:

```bash
export CLAUDE_CODE_USE_ANTHROPIC_AWS=1
export CLAUDE_CODE_SKIP_ANTHROPIC_AWS_AUTH=1
export ANTHROPIC_AWS_WORKSPACE_ID=wrkspc_01ABCDEFGHIJKLMN
export ANTHROPIC_AWS_BASE_URL=https://anthropic-proxy.example.com
```

The gateway's own token belongs in `ANTHROPIC_AUTH_TOKEN`, which you set if the gateway demands one. The skip setting is meant for gateways that sign requests themselves. A gateway that simply forwards headers unchanged works with `ANTHROPIC_AWS_BASE_URL` and normal authentication.